**Can I treat single-tag requests as a dry run to find the bad tag in a rejected batch?**

They find the bad tag, but they aren't a dry run. With the Claude Admin API for project tags (beta), errors that carry an `error_code`, such as `unknown_tag_key` or `tag_value_archived`, don't say which tag triggered them. Sending one tag per request is how you isolate it. Every request that the API accepts takes effect, though. Suppose you split a batch of four tags and the third one fails: the first two are now set on the project, and so is the fourth if you send it and it's accepted. The project can end up partly tagged, so record which tags went through and send the corrected tag afterward.